**Variable-prefixed commands under sandbox auto-allow**

A variable-prefixed command sets a variable before the program name, as in this example:

```bash
FOO=bar npm test
```

In Claude Code, commands of this form are an exception to auto-allow, the Bash sandboxing mode that approves most sandboxed Bash commands with no prompt. Claude Code can still ask about a sandboxed command that sets a variable first, or block it, even while auto-allow is turned on.